A district curriculum director is preparing a short staff briefing and needs a plain answer to one question: which teaching jobs do the skills bundled with Claude for Teachers cover?

The anthropics/k12-teacher-skills repository on GitHub includes four skills, each aimed at a different job:

- `k12-lesson-plan-creation` builds classroom-ready, standards-aligned lesson plans.
- `k12-lesson-differentiation` adapts an existing lesson into tiered versions and for specific student needs.
- `k12-lesson-prep` acts as a prep partner for a lesson the teacher already has.
- `k12-check-for-understanding` builds a 1–3 item formative check for a math standard.

For the briefing, he can sort them by starting point. Plan creation produces a new lesson, differentiation and prep both begin from a lesson already in hand, and the check for understanding begins from a math standard.